Three bug reports land on a developer at a community-theater ticketing service in one afternoon. A marketer can't post an open link to an interactive season calendar that Claude built, the thumb icons for grading answers are unavailable, and Claude refuses requests in the team's messaging workspace.

All three trace to one cause: the organization runs Claude Enterprise with customer-managed encryption keys (CMEK), which encrypt its data under its own key. In a CMEK organization, artifacts can be shared within the organization but not publicly, so colleagues can see the calendar while outside audiences can't be given it that way. Response ratings are off, and members can't give thumbs up or thumbs down. Claude in Slack is off and declines requests even if an admin turns the product on, so toggling that setting won't resolve the third report.